The maintainer of an open-source mapping library keeps a wiki page telling contributors where the project's Claude Code add-ons are published and which ones to switch on. People skip it. Settings can carry the same information. The add-ons are plugins, and the places they are offered from are plugin marketplaces.

`extraKnownMarketplaces` registers marketplaces for a repository or an organization. `enabledPlugins` turns individual plugins on or off per scope, a scope being the settings file the key is placed in. She adds both keys to the repository's project file, `.claude/settings.json`. They are allowed in any settings file, so they also work in user settings (`~/.claude/settings.json`), local settings (`.claude/settings.local.json`), and the managed settings an organization deploys.